**How should I represent the fields I want in Python when summarizing legal docs with Claude?**

One simple pattern is a Python list of strings called `details_to_extract`. Each string names a category and then lists its sub-items in parentheses. For a sublease agreement it looks like this:

```python
details_to_extract = [
    "Parties involved (sublessor, sublessee, and original lessor)",
    "Property details (address, description, and permitted use)",
    "Term and rent (start date, end date, monthly rent, and security deposit)",
    "Responsibilities (utilities, maintenance, and repairs)",
    "Consent and notices (landlord's consent, and notice requirements)",
    "Special provisions (furniture, parking, and subletting restrictions)",
]
```

In the first entry, the category is the parties, and the parentheses spell out which three are wanted. The list records the specific information that the summary should include, which matters because it can be hard for Claude to choose details without clear direction.